**Q: I'm fairly new to Anthropic's Files API. A teammate said that when it came out of beta, it got a way to go through files page by page. Did I hear that right?**

Your teammate is correct. When Anthropic moved the Files API out of beta and made it a stable API, files gained page-based pagination, meaning results can be read in pages. The Files API is the one served at `/v1/files`, and requests to it no longer need beta headers, though requests that still send them keep working.

Pagination was one of two additions to files that Anthropic's changelog listed with the move. The other was an optional expiration, after which a file's content can't be retrieved through the API.